**No verdict, no reason, and a flag that keeps repeating**

If one plugin shows up in every security inventory report with neither an `assessment` nor a `reason`, rerunning the job will not clear it. A compliance configuration prevented the scan, and the Plugins API for Claude Enterprise keeps reporting a `null` `reason` while that configuration stays in place. Tests on assessment values such as `warn` or `fail` have nothing to match here. What catches the plugin, run after run, is the check for `content_scan.status` equal to `errored`.